The billing administrator of a small design studio has linked the studio's Claude Console organization to a project-management app. She sees promotional credits on the account and assumes that they will absorb whatever the app uses.

That assumption may not hold. The app uses Anthropic's linked billing (beta), where the platform runs Claude for the customer and Anthropic charges the customer directly. Linked usage is billed to the customer's prepaid balance, meaning credit it purchased, or to its invoice if it's billed monthly. Some promotional credits can't be used to pay for it.

She should make sure that the studio has purchased credit or monthly invoicing, and not count on the promotional amount alone. Anthropic may update the list of what can pay as its credit programs change, so eligibility is worth rechecking over time.